**`owner_type=organization&source=manual` on the marketplaces endpoint**

This query on the Claude Enterprise Plugins API finds a marketplace that a release pipeline can upload into:

```
GET /v1/organizations/plugin_marketplaces?owner_type=organization&source=manual
```

Take the ID of the marketplace you want and pass it as `marketplace_id` when you create the plugin with `POST /v1/organizations/plugins`. The parameter is optional: a create request that leaves `marketplace_id` out puts the plugin in the library marketplace. Marketplaces synchronized from Git accept no uploads, so a pipeline looks for a `manual` one.